**Why a slow upward drift may mean nothing**

Several rounds in a row can each post a slightly higher point estimate than the one before and still show no real progress. If the intervals around those estimates overlap, the score of the Claude-powered app has not left the noise. Another content edit is the wrong next step in `/claude-api hillclimb`. The remaining failures should first be grouped by root cause, since some may come from the grader, the harness or plain variance. This condition is what the workflow calls a plateau.